`streamable_http_client` is the function from the Python `mcp` package that opens the connection to a Model Context Protocol (MCP) server when you wrap that server as custom tools for Claude Managed Agents (beta). It is imported from `mcp.client.streamable_http`. The import requires `mcp` 1.24 or later, because that release renamed `streamablehttp_client` to `streamable_http_client`.

```python
from mcp.client.streamable_http import streamable_http_client
```